**Taking someone out of an RBAC group in the Claude API is a DELETE with both the group ID and the user ID in the URL, right?**

Yes. Among the Claude API's organization endpoints, Remove RBAC Group Member is the one that removes a User from an RBAC Group, and both identifiers go in the path:

```
DELETE /v1/organizations/rbac_groups/{rbac_group_id}/members/{user_id}
```

Here `rbac_group_id` names the group and `user_id` names the User being removed from it.

One restriction applies. If an identity provider provisioned the group, meaning its source type is `"scim"`, the API cannot modify its membership, so this DELETE call is not a way to remove a User from such a group. The same limit holds for adding members to `"scim"` groups through the API.